Handling async tool output safely is a topic to study before building with async tools, the Claude Messages API feature (select models, such as Claude Opus 5.6) that sends a slow tool's result after the call was first answered as running. It is relevant in two situations. One is when your tools return text from outside your control. The other is when a tool takes a risky step, a deploy or a payment for example, and that second case is where it matters most.